**Cgroup-wide kills on a Claude Code self-hosted runner**

Cgroup-wide kills reach every process on a Claude Code self-hosted runner, a running `post-session` hook included. Two examples are systemd's default `KillMode=control-group` and the `SIGKILL` that Kubernetes delivers to the whole container once `terminationGracePeriodSeconds` expires. The hook runs in its own POSIX process group, but that isolation gives no protection against these kills. For that reason the grace period must cover the entire drain, the runner's graceful shutdown. Self-hosted environments are in public beta on Team and Enterprise plans.